**Files API and Skills API: beta status**

The Claude Files API (`/v1/files`) and the Claude Skills API (`/v1/skills`) are both out of beta, and requests to them need no `anthropic-beta` header. Claude Managed Agents endpoints differ, since they require that header. The general requirements still apply to files and skills: an `anthropic-version` header, for example `2026-10-21`, and an API key sent in `x-api-key` or as `Authorization: Bearer <key>`.